**Our Macs and Windows PCs are under MDM. Where exactly do I put the Claude Desktop SSH keys?**

The keys `sshConfigs`, `sshHostAllowlist` and `disableDesktopLocalSessions` belong in Claude Code's managed settings on each user's computer. If the computer has a mobile device management (MDM) policy for Claude Code, use that policy.

On macOS, the policy is the `com.anthropic.claudecode` managed preferences domain. On Windows, it is the registry key `HKLM\SOFTWARE\Policies\ClaudeCode`. Note that this is Claude Code's policy, even though the keys govern Claude Desktop's sessions; Desktop's own device management policy is a separate thing and is the wrong place for them. These instructions cover users who sign in to Claude Desktop with a Claude account.